**Q: If `convert_to_asm.py` in the instrument-data-to-allotrope skill can't auto-detect my file, that means allotropy doesn't support the instrument and I should parse it by hand, right?**

No, that conclusion doesn't follow. The instrument-data-to-allotrope skill, from the bio-research plugin in Anthropic's knowledge-work-plugins repository, notes that the auto-detection in `scripts/convert_to_asm.py` covers only a subset of the vendors that the allotropy library supports. An instrument can therefore be missed by auto-detection and still have a native allotropy parser that produces Allotrope Simple Model (ASM) output.

The skill tells Claude to check whether allotropy supports a user's file before falling back to manual parsing. You can run the same check by printing the vendors:

```python
from allotropy.parser_factory import Vendor

for v in Vendor:
    print(f"{v.name}")
```